Results of an MCP task can outlast the execution time of the request that produced them. For sensitive operations this extended retention has security implications, which SEP-1686 asks requestors (the side sending task-augmented requests) to consider carefully. The Model Context Protocol Tasks proposal, created 2025-10-20 and recording the `2025-11-25` specification's experimental tasks feature, suggests two optional measures. One is retrieving results soon after they are ready, and the other is requesting a shorter post-completion retention period through the millisecond value `keepAlive`.